# Design note: a Claude plugin's origin shapes its controls

All the Claude plugins on an account appear in one place, the "your plugins" list at claude.ai/customize/plugins/yours, which is also reachable through **Settings > Plugins**, or through **Customize > Plugins** if the sidebar shows **Customize**. From that list you turn plugins off, remove them, update them, or disconnect their connectors. Several behaviors depend on where a plugin came from.

**A marketplace you added.** A marketplace is a source of plugins. Selecting **Check for updates** pulls the latest from one you added. **Sync automatically** is an extra option for a marketplace you added yourself from github.com.

**Your organization's marketplaces.** Marketplaces that the organization syncs are governed by their own setting. Plugins from the organization's own marketplaces also lack **Edit with Claude**, the menu item that, where a plugin's menu shows it, opens a conversation with a prompt about changing that plugin.

**Anthropic's directory.** People can submit plugins they build to the directory. A plugin published there can be found and added on Free, Pro, Max, Ultra, Team, and Enterprise plans.

**Another member of your organization.** Plugins that someone shares with you are listed alongside the ones you added. Such a plugin depends on the sharer, since it stays in your list for as long as that person shares it. If it arrives turned off, open it and turn it on.

**Claude Code's own marketplaces.** These have a separate auto-update setting. Plugins installed from the Claude Code command line aren't added to your claude.ai account.